**Diff, prioritize, plan: three steps compared**

The last three steps of the reg-gap-analysis skill, in the privacy-legal plugin of Anthropic's claude-for-legal repository, all deal with gaps between a regulation and a company's practice, but each does a different job.

| Step | Unit of work | Question answered |
|---|---|---|
| Diff | One requirement | How far is current practice from the rule? |
| Prioritize | All gaps together | Which matter most? |
| Remediation plan | The whole regulation | Who fixes what, and by when? |

The diff is descriptive. For each requirement it notes what the regulation says and what the company currently does, rates the gap as None, Partial or Full, and specifies what is missing. Effort to close is labelled as a policy update only, a product change, a vendor renegotiation or a new process. Risk of non-compliance covers the regulatory penalty range, enforcement likelihood and reputational risk.

Prioritization ranks, because the skill holds that not every gap is equal. First is a hard deadline with teeth: an effective date plus active enforcement plus real penalties. Second is the ratio of effort to impact, where changed policy language costs little and a product rebuild does not. Third is work already half-done, as when being 80% there for GDPR may leave a small delta for a state law.

The plan assigns. Under a role-dependent work-product header from the config's `## Outputs` section, it gives the effective date and the start of enforcement. "Must-do before enforcement" and "Should-do (lower risk, not blocking)" are tables of Gap, Fix, Owner, Due and Status. Requirements rated None appear under "Already compliant", useful for the "we're mostly fine" message. Gaps that will not be fixed go under "Accepted gaps", with the documented rationale and who accepted the risk.